An allowlist needs proof of which server a tool lives on. For a Claude Enterprise organization's AI security server handling Inference hooks tool calls, names don't supply that proof, and neither does `tool_info.type`, because a different tool can arrive with identical values. Confirmation of the address comes solely from an `origin` accompanied by `verified_origin` set to `true`, which indicates that Anthropic itself connects to the server. The flag is there whenever `origin` is, and a `false` value signals only that Anthropic hasn't confirmed the origin.